Switching between text editor versions in a Claude Messages API request leaves a shared group of optional settings available. Two boolean flags (`strict` and `defer_loading`), an array of maps (`input_examples`), a caller list (`allowed_callers`) and `cache_control` are accepted by every version, and none of them has to be present. The versions that take all five are `text_editor_20250124`, `text_editor_20250429` and `text_editor_20250728`.

```json
"tools": [
  {
    "type": "text_editor_20250124",
    "name": "str_replace_editor",
    "allowed_callers": ["direct"],
    "strict": true
  }
]
```